To attach External Storage to an Anthropic workspace through Terraform, a configuration needs the `inference_data_privacy` argument, which is still in beta. The Anthropic Terraform provider, itself public beta software, offers that argument on a separate resource type named `anthropic_beta_workspace`. The underlying object is no different from the one handled by `anthropic_workspace`; the beta type carries the beta arguments as well. Pick either `anthropic_workspace` or `anthropic_beta_workspace` for each workspace, and do not manage a single workspace under both types.